"The job's finished, so the chat history clears itself, right?" asks the owner of a moving company, whose estimating agent talks customers through their furniture lists. The developer had assumed so and skipped writing any cleanup.

That assumption is wrong for Claude Managed Agents (beta, header `managed-agents-2026-04-01`). A session, the long-running interaction with the agent, is a stateful resource, and its transcript persists until the developer deletes it. Nothing removes it automatically.

If the company wants old estimates gone, deletion must be a step in its own code. A webhook subscribed to `session.status_terminated` can prompt that step: the event fires when a session hits an unrecoverable error or is archived, and `data.id` identifies the session. A delivery is dropped after up to three failed attempts, so the cleanup job should also list sessions through the API to catch any it missed.